`/workshop` is a skill bundled with The Research Desk, the SEC agents workshop for Claude Managed Agents in anthropics/cwc-workshops. It acts as a coach once the `research-desk/` directory is opened in Claude Code. The skill makes or guides each change and explains it along the way. It is invoked with commands such as these:

```
/workshop act 1
/workshop next
```